A developer who uses Claude Code is asked by his manager to get Claude working in the department's Slack channels, and to send around a link that introduces the product to colleagues. He searches the Claude Code docs and finds only a brief description with no setup steps.

The product he needs is Claude Tag, the Slack integration that lets anyone in a channel tag `@Claude` into a thread and assign it a task. Its setup and usage documentation lives on claude.com, so that is where he should read how to set it up and start using it. For his colleagues, he can share the Claude Tag product page at https://claude.com/product/tag.

Two conditions belong in his note to the manager: Claude Tag is available on Team and Enterprise plans, and the access that `@Claude` has is configured by admins.